Nobody touched a scheduled deployment in Claude Managed Agents, yet a webhook says that it was archived. The explanation can lie with the agent, since archiving or deleting the agent triggers `deployment.archived` just as direct archival does. Five more events complete the deployment's lifecycle. Creation sends `deployment.created`, a change such as a new schedule sends `deployment.updated`, a requested or automatic pause sends `deployment.paused`, resumption of the schedule sends `deployment.unpaused`, and permanent removal sends `deployment.deleted`.